Dropping every standard tool was the blunt fix a developer applied to an escape-room company's puzzle-testing agent, because testers wanted solutions worked out from the puzzle text with no internet lookups. That removed more than intended.

Claude Managed Agents (`client.Beta` in the Go SDK) lets the agent toolset stay while individual tools are switched off. The toolset's `Configs` field holds per-tool settings, and two entries remove web fetch and web search:

```go
OfAgentToolset20260401: &anthropic.BetaManagedAgentsAgentToolset20260401Params{
    Configs: []anthropic.BetaManagedAgentsAgentToolConfigParamsUnion{
        {OfWebFetch: &anthropic.BetaManagedAgentsWebFetchToolConfigParams{Enabled: anthropic.Bool(false)}},
        {OfWebSearch: &anthropic.BetaManagedAgentsWebSearchToolConfigParams{Enabled: anthropic.Bool(false)}},
    },
},
```

Each web tool has its own union variant and its own params type, so both entries are written out. `Enabled` is set with the helper `anthropic.Bool(false)`. The block is one element of `Tools` in the `anthropic.BetaAgentNewParams` passed to `client.Beta.Agents.New`.